Looking at the floor map in a morning report, a shift lead sees most machines as tinted boxes, but two have dashed outlines and no status color. She wants to know what the difference means.

The Claude for Manufacturing artifact style guide defines the drawing rules for this map, called the floor schematic. Zones are `--paper-raised` rectangles, or outline polygons, with a `--line` stroke and the zone name in `--text-sm`, colored `--ink`. Machines are boxes filled with their state's soft token and stroked with its strong one: `--good`, `--warn` or `--critical`. A machine in a warning state, for instance, gets a `--warn-soft` fill and a `--warn` stroke.

The dashed boxes are the other cases. Machines in the *No data*, *OEE N/A* or *mapping not confirmed* states use `--paper`, the page background color, with a dashed `--line` stroke.